Admins and security teams who want to know what the merging of Chat and Cowork changes for their organization, when those changes happen, and how to switch over are the audience Anthropic invites to one of its webinars. Available on demand and presented by Anthropic's team, it carries the title "Unified Claude: What it means for admins."